`/ip-legal:clearance`, the first-pass trademark triage skill in Anthropic's claude-for-legal repository, has a defined response for the case where it finds similar marks in the databases it searched. It states that attorney review is required before the mark is adopted, filed or marketed. The skill adds that the next step is often a full professional search, whose purpose is to find everything the triage missed.